**Why would I re-read a Claude Tag Bundle before pushing a list that I already have saved? My copy is the one I trust.**

Because names in your copy can go stale. When a GitHub repository is renamed, your stored list keeps the former name, and another repository may have taken that name since. Sending the former name in an update can then grant Claude access to that other repository.

So if you store a Bundle's repository list in your own systems, read the Bundle again first and update the stored names from that fresh read before you send the list. In the Anthropic Python SDK, that read is `client.beta.organization.claude_tag.bundles.repositories.retrieve` with the Bundle ID. It's part of the Claude Tag API, in beta for Claude Enterprise organizations only.